**Five service objects, five clients. Do they share connections?**

*Each of our Ruby service classes runs `Anthropic::Client.new` in its initializer. I believed that the gem kept one global pool underneath, so this costs nothing. True?*

That belief is mistaken. In the Anthropic Ruby SDK, every `Anthropic::Client` instance has its own HTTP connection pool, with a default size of 99. Five instances mean five separate pools, and connections held by one aren't available to another.

For that reason, the recommendation in most settings is to create the client once for each application and pass it to whatever needs it:

```ruby
ANTHROPIC = Anthropic::Client.new
```

Your service classes can all call that single instance, even from different threads, because client instances are threadsafe.